`metadata.logged_time` differs from the other two timestamps on an Open Cybersecurity Schema Framework (OCSF) 1.6.0 event mapped from an Anthropic Compliance API Security posture activity. It records when you stored the activity (`stored_at`), in milliseconds since the Unix epoch. Both `time` and `metadata.original_time` derive from the activity's RFC 3339 `created_at`: `time` is epoch milliseconds truncated to a whole number, and `metadata.original_time` is the untouched string.

```json
{
  "time": 1794495872517,
  "metadata": {
    "original_time": "2026-11-12T15:04:32.517208Z",
    "logged_time": 1794495910000
  }
}
```